Claude Code on a member's computer, or another client on the company network, loses the ability to sign in when the OAuth metadata that it reads lists tunnel hostnames, which accept connections only from Claude. A Claude Enterprise organization with such clients should set the Tunnel OAuth configuration on its MCP tunnel connector. The method that causes the breakage edits both the authorization server's and the MCP server's documents once the authorization server is routed, and it's called publishing split metadata.